**The `Content-Security-Policy` meta tag on custom eval pages**

A `Content-Security-Policy` meta tag goes on every custom eval or hillclimb page, the extra HTML views built beside `report.html` with the `claude-api` skill. Its job is to stop anything embedded in the page from loading resources from the network. The exact policy is:

```html
<meta http-equiv="Content-Security-Policy" content="default-src 'none'; script-src 'unsafe-inline'; style-src 'unsafe-inline'; img-src data:">
```

With this policy in force, images are inlined as `data:` URIs.